Two scheduled jobs share a Java codebase at a travel-guide startup. One tags thousands of hotel photos' captions each night with nothing unusual. The other writes full destination guides and depends on a capability that is still in beta. The developer wants to know whether both can call the same entry point.

Both jobs suit Claude's Message Batches API, which handles Messages API requests asynchronously at 50% of standard prices, but the Claude Java SDK gives them different client paths:

```java
client.messages().batches()         // ordinary batches
client.beta().messages().batches()  // batches that need a beta feature
```

The caption job stays on the first path. The guide job takes the second, imports `BatchCreateParams` from `com.anthropic.models.beta.messages.batches`, and names its beta with `.addBeta(...)` on the outer `BatchCreateParams` builder. On that path the result classes are `BetaMessageBatch` and `BetaMessageBatchIndividualResponse`.